`AnthropicGoogleCloudClient` is the C# SDK client for Claude Models on Google Cloud (Anthropic managed), the Anthropic-operated Claude API reached through a Google Cloud project. The client is in beta. Both the package to install and the namespace to bring into scope are named `Anthropic.GoogleCloud`.

```bash
dotnet add package Anthropic.GoogleCloud
```

```csharp
using Anthropic.GoogleCloud;

var client = new AnthropicGoogleCloudClient();
```